"Tool use with Claude" is a section of the Claude Academy course "Building with the Claude API". After an introduction and a project overview, its lessons cover Tool functions, Tool schemas, Handling message blocks, Sending tool results, Multi-turn conversations with tools, Implementing multiple turns, Using multiple tools, Fine grained tool calling, The text edit tool, and The web search tool. The section closes with a quiz on tool use with Claude.